An airline-catering firm has a tidy access chart for its Claude rollout: engineers get developer access, the data science group gets its own API keys, and the support desk gets limited access for customer tools. Then procurement announces that Claude will be used through Claude Platform on AWS.

The chart describes team isolation with workspaces, the divisions of an organization used for cost allocation and access control. Each of its three lines relies on workspace roles or API keys, and those work differently on Claude Platform on AWS and on Claude Models on Google Cloud (Anthropic managed).

The firm should not assume that the chart carries over unchanged. Before planning its workspaces, it needs to check how access works on the chosen cloud platform and adjust the design. One related difference is that spend limits are not available for the default workspace on either of those two platforms.